The review of shell commands in Manual mode places one demand on an organization's own proxy: it should pass each request through unchanged. In Claude Desktop 19.39161.1 or later, Claude tab sessions in **Manual** mode ask the inference provider, here Claude Models on Google Cloud (Anthropic managed), to review Claude's shell commands and the sub-agents it starts. If the proxy refuses requests that ask for this review, turns in the Claude tab can fail.